Rereading his draft for a Claude Code plugin skill, a former teacher turned developer notices that nearly every line begins with "You should" or "You need to". He wonders whether that habit matters. The skill-development skill in Anthropic's plugin-dev plugin requires imperative/infinitive form, meaning verb-first instructions, not second person. Its stated reason is that this maintains consistency and clarity for AI consumption.

Correct (imperative):

```
To create a hook, define the event type.
Configure the MCP server with authentication.
Validate settings before use.
```

Incorrect (second person):

```
You should create a hook by defining the event type.
You need to configure the MCP server.
You must validate settings before use.
```

He revises the body of SKILL.md by dropping "You should", "You need to" and "You must", so that each instruction opens with the verb or with a "To accomplish X, do Y" construction.